`_state.json` is the state file of an eval hill-climb on a Claude-powered app, and it stores the agreed goal. An example for a cost-reduction climb:

```json
"approve_each_round": false,
"goal": {"target": "cost_usd", "direction": "lower", "hold": ["accuracy"]}
```

Here `target` is `cost_usd`, `direction` is `lower`, and `hold` names `accuracy` as the metric to keep steady. With the goal on record, a resumed session does not silently revert to climbing the score.